# Migration walkthrough: from PDF uploads to page images for table coordinates in Claude (Python)

An invoice parser that sends PDFs in a Claude `document` block cannot control page size. The API rasterizes pages server-side, and the block does not accept `transformations`, the field that turns resizing into an error. An image block does accept it, even when nested in a document's content. For dependable coordinates, rasterize the pages yourself and pre-resize them.

Compute the target with Anthropic's reference helper, which returns the pre-padding size or, for an image that already fits, the input:

```python
import math

def resized_size(width, height, max_edge=1568, max_tokens=1568):
    def fits(w, h):
        return (
            math.ceil(w / 28) * 28 <= max_edge
            and math.ceil(h / 28) * 28 <= max_edge
            and math.ceil(w / 28) * math.ceil(h / 28) <= max_tokens
        )

    if fits(width, height):
        return (width, height)
    if height > width:
        resized_h, resized_w = resized_size(height, width, max_edge, max_tokens)
        return (resized_w, resized_h)
    aspect_ratio = width / height
    lo, hi = 1, width
    while lo + 1 < hi:
        mid = (lo + hi) // 2
        if fits(mid, max(round(mid / aspect_ratio), 1)):
            lo = mid
        else:
            hi = mid
    return (lo, max(round(lo / aspect_ratio), 1))
```

Confirm the model's resolution tier first. Standard-tier models use the defaults, and high-resolution-tier models need `max_edge=2576, max_tokens=4784`.

Send each resized page without padding, since Claude pads it and the origin stays put. Ask explicitly for pixel coordinates and apply them straight to the page image you sent.

Suppose a 1075×1520 page was sent at 924×1307 and a table corner comes back at (231, 980). Dividing by the sent size gives about (0.25, 0.750). The padded height, 1316, would give 0.745 and the original height 0.645, both wrong.

To pre-check an embedded page marked `"transformations": {"oversized_image": "error"}`, call the Token counting endpoint, which rejects it as Messages would. It refuses URL and file ID images, and a successful count does not guarantee the image is within Messages request limits.